**Settings and variables added in Claude Code 2.1.0**

The `language` setting, new in Claude Code 2.1.0, configures Claude's response language:

```
language: "japanese"
```

`respectGitignore` became supported in `settings.json`, giving per-project control over the behavior of the @-mention file picker. `IS_DEMO` is an environment variable that hides the email and organization from the UI, which is useful for streaming or recording sessions. `CLAUDE_CODE_FILE_READ_MAX_OUTPUT_TOKENS` is an environment variable that overrides the default file read token limit.